An identity engineer at a travel booking company hands out credentials by hand to every developer who wants Claude Code, and he is tired of it. He would prefer that developers sign in with the company account they already use, while model requests still go to the company's cloud provider.

The Claude apps gateway is the Claude Code deployment option for this. It is a self-hosted gateway, so his organization runs it. It adds IdP sign-in, meaning sign-in through the organization's identity provider, in front of the service that supplies the model. That service can be the organization's cloud provider or the Anthropic API, so the gateway applies in either arrangement. Because he must host it, it differs from Claude for Teams and Claude for Enterprise, which include SSO and require no infrastructure setup.